Mapping which sensitive or complex code an attacker can reach too early is the job of one stage in the Claude Security plugin for Claude Code. "Early" here means before authentication, without any victim interaction (0-click), or ahead of the protocol state transition meant to gate the code, whatever configuration is needed to get there. The stage assigning Claude this work is the Early Reachability Audit (`early-reachability-audit.md`), second in the attack-surface-analysis skill's pipeline in anthropics/claude-plugins-official. It operates under the rules set in that skill's SKILL.md.